**Q: I installed next-steps from the community plugin marketplace on GitHub. I figure that repo is sticking around and the plugin will keep loading, right?**

You shouldn't count on that. The anthropics/claude-plugins-community repository, which holds the next-steps plugin, is marked deprecated, and its README says it "will be archived and then deleted." The same warning says that plugins installed from this marketplace may stop loading, and it asks users to install them again from claude.ai/plugins. That address is also where the README sends anyone looking for plugins instead of the GitHub repository. Note the wording: the plugins may stop loading, which is a stated risk rather than a certainty.